Tomás, a third-year student, already answered questions about his jurisdiction and weak subjects when he set up the Law Student plugin from Anthropic's claude-for-legal repository. He also has an earlier schedule with a record of past sessions, and he worries that asking for a plan again will wipe it.

The plugin's `study-plan` skill begins by loading his profile from this file:

```
~/.claude/plugins/config/claude-for-legal/law-student/CLAUDE.md
```

From it, the skill reads the bar jurisdiction, exam format, bar date, current classes (for non-bar use), weak MBE and essay subjects, prep course and target study hours per day. It then loads `study-plan.yaml` from the same folder if that file exists. The instruction for that file is "extend, don't overwrite", so Tomás's existing plan is built on instead of replaced.